**Q: Error messages in anthropic-sdk-typescript: what has to go in them?**

The repository's contributor guide, CLAUDE.md, requires error text to be actionable. A message names three things: the option, where its value came from, and the fix. Each failed check also has its own message, so two different checks don't share one piece of text. That message includes the actual value, with one exception: the value is left out when it is a secret. The guide lists this among the rules that every client library shares, so it doesn't depend on TypeScript.